A #REF! error in a three-statement model commonly traces to a broken link to an external file or a deleted range, while #DIV/0! tends to show up in early periods before revenue ramps. Wrong numbers after copying a formula across periods point to mixed absolute/relative references, and pressing Ctrl+\ in Excel exposes formulas that differ between projection columns. A circular reference warning is not always a fault, because interest calculations may use one on purpose. These issues are listed in Step 3 of the 3-statement-model skill in Anthropic's model-builder plugin.